**Q: I'm new to Graph permissions. What do I grant the Entra app so that Claude Desktop's local Microsoft 365 connector can read mail, calendars and files?**

The app needs delegated Microsoft Graph permissions with admin consent. In the app registration, go to **API permissions → Add a permission → Microsoft Graph → Delegated permissions** and add the scopes (named permissions) that the connector will request. For the local Microsoft 365 connector in Claude Desktop on 3P, the defaults are:

- `User.Read`
- `Mail.Read`
- `Mail.Read.Shared`
- `Calendars.Read`
- `Calendars.Read.Shared`
- `Files.Read.All`
- `Sites.Read.All`
- `Chat.Read`
- `OnlineMeetings.Read`
- `offline_access`

Adding the scopes is only half of the step. Afterward, select **Grant admin consent for {your organization}**.